**Microsoft 365 content that `sensitivityLabels` leaves open**

The `sensitivityLabels` list on Claude Desktop's local Microsoft 365 connector blocks files and Outlook email that carry listed Microsoft Purview labels. Four other kinds of Microsoft 365 content aren't blocked by it: Teams messages, SharePoint site pages and list items, meeting transcripts, and calendar events. For calendar events this holds even when the event's invitation is blocked as an email.